An admin who links the wrong sister organization, or who picks **Customer use** by mistake, can't reverse that step alone. The same holds once the terms are accepted. These three actions in Anthropic's Verification Portal are examples of the choices that a company can't take back on its own, and the list isn't necessarily complete. They belong to the setup that turns on Enterprise Frontier Safeguards (EFS, in beta) for a company approved to use it with Claude.